One agent can combine several tool integrations in a single workflow on Claude in Microsoft Foundry hosted on Azure. It selects the right tool by means of tool search, runs a web search, and brings in a document. An external tool is called via the MCP connector, and structured outputs give the returned result its shape. An agent doing these things is built as a demonstration in the on-demand session titled "Claude in Microsoft Foundry: Tool Integrations in Practice."